A designer who has finished crafting a design should keep it, with Claude supplying interactivity and respecting each pixel already in place. That principle is summed up in the phrase "AI should meet designers where they are," which Anthropic's case study attributes to Figma Make product manager Holly Li. She also reported that, over successive Claude updates, prompts came to yield sophisticated designs featuring thoughtful motion, gradients and varied typography.